`eventId` and the cursor are two values that an MCP Events server attaches to each delivered event, and both should be derived from the upstream system where the event happened. For `eventId`, the server uses the upstream system's own stable event ID. For the cursor, a marker of position in the event stream, the server encodes the upstream position. Clients of this Beta Model Context Protocol extension can then deduplicate events and resume after an interruption.